**Q: Claude already defends against prompt injection. Can I ignore it with third-party connectors?**

No. Claude does have built-in protections, but you should still stay aware of prompt injection risks whenever you use a connector built by someone other than Anthropic. The advice is the same regardless of the connector's label, so it covers Verified connectors with a checkmark, Community connectors and Custom connectors that you added yourself.

It sits alongside the other precautions for third-party connectors in Claude: connect only to developers and organizations you trust, review the requested permission scopes carefully when you authenticate, and watch for unexpected changes in tool behavior.